# How to upload a new Plugin with the Claude Plugins API

The Create Plugin endpoint, `POST /v1/organizations/plugins`, creates a Plugin owned by your organization, together with its first version, from files that you upload.

**1. Check that your organization is eligible.** The Plugins API is available only to Claude Enterprise organizations. Claude Platform (Claude Console) organizations cannot use it, and neither can organizations with HIPAA readiness enabled.

**2. Get the right credential.** The endpoint accepts an Admin API key with the `write:plugins` scope. Each organization gets 60 requests per minute, and all Plugins API requests that create, change, or delete something share that allowance.

**3. Choose a header.** The `anthropic-beta: ce-plugins-2026-09-01` header is accepted but not required. If you leave it out, you must send `anthropic-version`.

**4. Gather the files.** Send one part per file, or a single `.zip` or `.plugin` archive that holds them all. Either way, the upload must include the manifest, `.claude-plugin/plugin.json`.

**5. Send the request as `multipart/form-data`.** Name every file part `files[]`, because a part named plain `files` is not read. For per-file uploads, set each part's filename to the file's path within the Plugin. The body also takes two optional fields, `marketplace_id` and `release_notes`.

The cURL command below uses `$API_BASE` for the API host and leaves out the Admin API key, which you still need to supply:

```bash
curl -X POST "$API_BASE/v1/organizations/plugins" \
  -H 'anthropic-beta: ce-plugins-2026-09-01' \
  -F 'files[]=@plugin.json;filename=.claude-plugin/plugin.json' \
  -F 'files[]=@SKILL.md;filename=skills/review-pr/SKILL.md' \
  -F 'release_notes=First version of the review skill'
```

Both local files sit in the working directory here, and the `filename` values place them at their paths inside the Plugin.